Memory is one of the everyday-work features of Claude Desktop on third-party (3P), the deployment mode of Claude Desktop that routes model inference through a provider the organization configures. On 3P, Memory is stored on the device, not on Anthropic infrastructure. It comes with a limit: nightly summary generation is not available in Chat on 3P.